When a hire falls through after the Claude Enterprise invitation went out, the emailed link can be deactivated as long as the invite is still `pending`. If the person already accepted, withdrawal returns 400 and they have to be removed as a member instead. An invite that has `expired` also returns 400. The Admin API call is `DELETE /v1/organizations/invites/{invite_id}`, made with a `write:members` key; in the Python SDK it reads:

```python
client = anthropic.Anthropic()

client.organization.invites.delete("invite_01QrStUvWxYzAbCdEfGhIj")
```